Claude Tag (beta), Anthropic's product that brings Claude into Slack as a teammate, was not yet covered by Anthropic's Business Associate Agreement (BAA) as of the company's September 14, 2026 article "How healthcare organizations use Claude Tag." Several healthcare organizations were using it at that time, and they did so in channels and with connectors that never touch protected health information (PHI).